**Q: Our team already runs self-hosted sandboxes with `ant beta:worker` and an environment key. Can we just point that setup at Claude Models on Google Cloud (Anthropic managed)?**

That setup won't transfer. Self-hosted sandboxes are in beta on this Anthropic-operated platform, with three differences to plan for:

1. **The worker is your code.** Neither `ant beta:worker` nor the SDK worker helpers are supported, so you write your own worker against the Environments Work endpoints.
2. **Authentication changes.** The worker uses Google Cloud credentials, not an environment key.
3. **Memory stores are unavailable.** Sessions on that worker can't use them.

Check the third point early. If your agents depend on memory stores, that part of the design needs rework along with the worker.